**`process.env` timing in the quickstart's `src/managed-agents.ts`**

`src/managed-agents.ts` in Anthropic's Chat SDK × Managed Agents quickstart is where the Anthropic client reads `process.env`, and it does so at module scope, meaning as the module is imported. This places a requirement on any deployment host: secrets must already be present in `process.env` before imports run. On runtimes other than Node, the way to meet it is to enable the platform's Node-compat env shim.